# Code review: document resources in an MCP Python server

This review covers two resources (data exposed to clients at URIs) submitted for a Model Context Protocol (MCP) server that uses the MCP Python SDK. `mcp` is the server object and `docs` is a dictionary of document text.

```python
@mcp.resource("docs://documents", mime_type="application/json")
def list_docs() -> str:
    return json.dumps(list(docs.keys()))

@mcp.resource("docs://documents/{doc_id}", mime_type="text/plain")
def fetch_doc(name: str) -> str:
    return docs[name]
```

**Decorators: approved.** Both the direct resource (fixed URI) and the templated resource (URI with a parameter) use `@mcp.resource()` with a URI and a `mime_type`. One decorator serves both types.

**`json.dumps` is unnecessary.** The SDK serializes whatever a resource function returns. Return `list(docs.keys())` and annotate the function as `list[str]`.

**The argument name has to follow the URI.** For a templated resource, the SDK parses the parameters out of the URI and passes them as keyword arguments. The name inside the braces becomes the argument name, so `{doc_id}` calls for an argument named `doc_id`, and `name` should be renamed.

**Unknown IDs deserve a clear error.** Check that the document exists, and raise a `ValueError` that names the missing ID.

The revised templated resource:

```python
@mcp.resource(
    "docs://documents/{doc_id}",
    mime_type="text/plain"
)
def fetch_doc(doc_id: str) -> str:
    if doc_id not in docs:
        raise ValueError(f"Doc with id {doc_id} not found")
    return docs[doc_id]
```

The function contains no URI parsing and no serialization code, because the SDK handles both.